**An overnight retry queue and profile-wide revocation**

A retry queue that holds failed jobs for more than a day can leave OAuth tokens unrevoked in the Claude Platform OAuth beta. The affected job is a revocation of all your app's connections on a user profile that came back with HTTP `503`. Run late, it ends active connections and ignores the leftovers of those the first attempt ended. The one-day limit applies to requests that name a `user_profile_id`. Past it, revoke the leftovers by sending each stored `connection_id`, which may be retried whenever you like.